Before approving a change, a tech lead at a recipe publisher asks a plain question: once Claude can reach the internal editorial-calendar MCP server, what is protected and what isn't? The developer proposing the change uses an MCP tunnel in Claude Enterprise and has no written answer yet.

The Security model reference page for MCP tunnels in Claude Enterprise addresses this directly. It explains what a tunnel protects and what remains, so the developer can base the review on that page.

Two rules about routes also belong in the review. A route maps a name to a server's internal URL, as in `docs: http://docs-mcp.example.corp:8080`. It exposes each path on that internal host and port to Claude and to any process that can reach the tunnel's proxy. Routes should point only to MCP servers that require OAuth and, if sign-in needs it, to their authorization server.